Test-split transcripts, artifacts and judge explanations are linked from a custom hillclimb results page, never quoted or embedded, and the session building the page never opens them. The test split is the held-out portion of the eval used while a Claude app is improved round by round. Transcript lines may be quoted on the page only where `change.md`, the note describing a round's change, already quotes them.